`refresh_token` and `access_token` from a Linked billing code exchange (Claude Platform, beta) are delivered a single time. Requests that you bill as your operator service account work without them, but you should save them regardless, because using a separate credential for each customer depends on having them. The refresh token is the costly one to lose: getting it again requires you to unlink the customer and have them link again.